**Troubleshooting: "Your credit balance is too low" on an organization linked to a Claude Max, Ultra, or Team plan**

**Symptom 1.** Claude API requests return:

```text
Your credit balance is too low to access the Anthropic API. Please go to Plans & Billing to upgrade or purchase credits.
```

**Cause.** The Claude Console organization's balance is exhausted. The monthly API credits included with the plan are gone, and no purchased credits remain. Requests stay stopped until the next monthly credits arrive. Anthropic never charges the usage to the Claude plan, so the subscription does not act as a fallback.

**Fix.** Open the Console Billing page at `platform.claude.com/spending/billing`, then purchase credits or turn on auto-reload, the setting that tops up the purchased balance. An organization that holds purchased credits keeps serving requests from them once the included credits run out.

**Symptom 2.** Claude Code displays:

```text
Credit balance too low · Add funds: https://platform.claude.com/spending/billing
```

**Cause.** This message can appear while included credits are still available. The organization holds only those credits and has sent a request they do not cover. A Claude Code session is such a request: the included credits pay for the Claude API, Claude Managed Agents, the Claude Agent SDK, and the playground, but not Claude Code.

**Fix.** Add funds at the address in the message.

**Follow-up.** To see how much the organization has been spending on the Claude API, check the Cost page in the Console at `platform.claude.com/spending/cost`.